Routing a Claude Platform MCP tunnel (research preview) to an in-cluster Service, such as `http://hello-mcp:9000`, can call for one more line of configuration than the route itself. The reason is that Service addresses on certain managed Kubernetes distributions fall outside the standard private ranges. When editing the Helm chart's `values.yaml` for such a cluster, cover those addresses for upstream IP validation by adding `gateway.config.upstream.allowed_ips`.